`prompts/canopy/BUILD_PLAN.md` is a project specification in the GitHub repository anthropics/riv2025-long-horizon-coding-agent-demo, which was built for the AWS re:Invent 2025 demo and is now archived and unmaintained. The file describes Canopy, a JIRA-like project management application with issues, sprints, Kanban boards, epics and dashboards. Its `final_integration_test` element holds 12 numbered end-to-end test scenarios. Each one is a numbered list mixing user actions with "Verify" checks, and each uses made-up sample data, such as a project called "My First Project" or an epic called "User Authentication".